**Q: I keep refreshing flight searches hoping the fare goes down. Is there a Claude plugin that can do the watching for me?**

SlickTrip is built for that. It is a plugin listed in the Claude marketplace that lets you search flights, hotels and seats, then get alerted the moment a price drops. Its listing states the purpose in one line: "SlickTrip watches travel prices so you do not have to refresh a search." You run the search through Claude, set an alert on what you want, and SlickTrip continues checking without you. The notice reaches you by email or text message.